**Can I stream while using a beta feature in Ruby?**

*I need to turn on a Claude API beta, and I suspect that means giving up the streaming helpers in the Ruby SDK. True?*

No, you keep them. For beta features, the Claude API Ruby SDK provides `client.beta.messages.stream(..., betas: [...])`, where `betas:` lists the betas you are enabling. It offers the same helpers as `client.messages.stream`, so code built on `stream.text` and `stream.accumulated_message` carries over.

```ruby
stream = client.beta.messages.stream(
  model: :"claude-opus-5-6",
  max_tokens: 64000,
  messages: [{ role: "user", content: "Write a haiku" }],
  betas: beta_names
)

stream.text.each { |text| print(text) }
message = stream.accumulated_message
```

Here `beta_names` stands for your own array of the betas to enable.